**Which Claude Managed Agents operations can be taken back?**

Before automating an operation on Managed Agents resources, it helps to know whether a mistake can be corrected. The operations below fall into two groups.

**Recoverable: a session budget.** A budget caps what a session may spend, with the amount expressed in cents ("500" is $5). It is the right tool for a spend limit, better than watching usage and interrupting the session from your own code, because the platform applies its check ahead of every model request. Reaching the cap pauses the session with `stop_reason: budget_reached` instead of terminating it. If the cap turns out to be too tight, update the budget to a value above the consumed list cost, or remove it with `"budget": null`, and the paused work resumes automatically.

**Not recoverable: archiving and deleting.**

| Operation | Result | Way back |
|---|---|---|
| `client.beta.sessions.archive(sessionId)` | The session is read-only | None; no unarchive exists |
| `client.beta.sessions.delete(sessionId)` | The session is deleted | None; deletion is permanent |
| Archiving an agent | New sessions can't reference it | None |
| Archiving an environment | New sessions can't reference it | None |

The word "archive" can suggest storage that may be reopened later, but for sessions, agents and environments alike it is a one-way step. Sessions should be archived or deleted only on the user's explicit request. For an agent or environment, the question to settle first is whether any future session will need it, because after archiving none can be created against it.